# Design Note: A Slack Chat Bot on the Claude Agent SDK (Python)

**Goal.** Serve continuous chat traffic from self-hosted, long-running containers, and let conversations resume after a container is replaced.

**Entry point.** Each container exposes one HTTP or WebSocket port. Our application owns that port and calls the SDK internally. The `claude` CLI subprocess behind each session never listens on the network, so there is no subprocess port to route to.

**Routing.** A load balancer fronts a pool of containers and uses consistent hashing on `sessionId`. A session stays on one container and one live subprocess until it is evicted or that container restarts.

**Resources.** We begin at 1 CPU, 1 GiB RAM, and 5 GiB disk per agent, a reasonable figure for a fresh instance. Longer sessions and heavier tool use raise memory, so final sizing follows our actual session lengths and concurrency.

**Persistence.** A `SessionStore` adapter mirrors transcripts to durable storage, and a displaced session resumes by ID:

```python
from claude_agent_sdk import query, ClaudeAgentOptions, SessionStore


async def resume(user_input: str, session_id: str, session_store: SessionStore):
    async for message in query(
        prompt=user_input,
        options=ClaudeAgentOptions(
            resume=session_id,
            session_store=session_store,
        ),
    ):
        print(message)
```

Two properties of the store shape the design:

- It does not replace local disk. The subprocess writes locally first, and the SDK forwards a copy of each batch. A fresh session keeps its local transcript after the run, whereas a run resumed from the store removes its local copy at the end. For resumed sessions, the store holds the only durable copy.
- It carries transcripts and nothing else. `CLAUDE.md` memory files and working-directory artifacts are outside its scope, so we mount a shared volume for them. Syncing them separately is the other option.